Which platforms let a Claude agent keep what it learned after a session ends? There are four: Claude Models on Google Cloud (Anthropic managed), Claude Platform on AWS, Amazon Bedrock and the Claude API. All four list the capability as beta and available for all models, and all four expose it through the Managed Agents API. Sessions on self-hosted environments can't use it on Claude Platform on AWS or on Claude Models on Google Cloud (Anthropic managed). The capability is called memory stores, part of Claude Managed Agents.